`block_etc_writes` is an example hook callback for the Python Claude Agent SDK, meant for the `PreToolUse` event that fires before a tool call. It takes `input_data`, `tool_use_id` and `context`, reads `file_path` from the tool's input with an empty string as the default, and denies the call if the path starts with `/etc`. Any other path gets `{}`, which makes no decision and leaves normal permissions in effect.

```python
async def block_etc_writes(input_data, tool_use_id, context):
    file_path = input_data["tool_input"].get("file_path", "")

    if file_path.startswith("/etc"):
        return {
            "systemMessage": "Remember: system directories like /etc are protected.",
            "hookSpecificOutput": {
                "hookEventName": input_data["hook_event_name"],
                "permissionDecision": "deny",
                "permissionDecisionReason": "Writing to /etc is not allowed",
            },
        }
    return {}
```